On the 18th, a developer's Claude Ultra plan renews and $200 USD of included Claude API credits land in the Claude Console organization behind her plant-care advice app. She expects the organization's monthly spending tally to start over that day too, yet it still includes everything used since the 1st.

Two separate schedules are running. The monthly spend cap on an organization resets on the first of each calendar month. The API credits that come with Max, Ultra, and Team plans refresh on the plan's billing cycle, or monthly for annual plans. These credits leave rate limits and spend limits working as they normally do, so requests paid with credits count toward the cap. To plan her month, she tracks both dates: the 1st for the cap and the 18th for new credits.